At an event-planning company, each conference gets its own collection of agent notes, which is retired once the event ends. The developer's inventory script shows only current conferences, and he wonders where last season's collections went.

The retired collections are hidden by a default filter. Claude Managed Agents memory stores (beta) hold agent notes across sessions, and listing returns the stores in the workspace while excluding archived ones unless asked. Setting `include_archived` to `true` brings them into the results. With the Python SDK:

```python
for memory_store in client.beta.memory_stores.list(include_archived=True):
    print(memory_store.id, memory_store.name, memory_store.archived_at)
```

Every store in the loop exposes `id`, `name`, and `archived_at`. The option's spelling depends on the SDK language: Java and PHP call it `includeArchived`, while C# and Go call it `IncludeArchived`.